Overnight, an agent reconciles supplier invoices for a restaurant group. It runs on Claude Managed Agents, and the developer skipped writing any cleanup step, trusting the company's no-storage agreement with Anthropic to clear each run's history.

That history stays. Claude Managed Agents is a stateful resource: session transcripts persist until you delete them. Legacy zero data retention (Legacy ZDR), which stops Anthropic from storing prompts and responses at rest after an API response apart from legal or misuse needs, therefore does not cover it. If the developer wants finished reconciliation runs gone, deleting those transcripts has to be part of the workflow. The exception is self-hosted Claude Managed Agents, where you store the transcripts yourself, so the restaurant group's own storage would hold them in that setup.